Cleavage at low pH, oxidation and N-glycosylation each have a rule that can be checked on a designed binder. A D-P bond signals acid lability. Oxidation concerns Met and Trp, plus exposed His and Cys, once the side chain's relative solvent-accessible surface area passes roughly 20%, whereas a buried Met carries low risk. Glycosylation is signalled by the sequon N-X-[S/T] where X is not P, which gets reported even though it is relevant only for expression in eukaryotic hosts. All three rules come from the Binder Gauntlet developability reference in Anthropic's anthropics/life-sciences repository.